Someone on Ingrid's editorial team attached the wrong item to an agent conversation, and she is writing a small cleanup script to inspect it and then change or remove it. Her draft passes the conversation's ID as the first argument everywhere, which is the mistake.

For beta Managed Agents in the Anthropic TypeScript SDK, an item attached to a session is a resource. The methods that act on one resource, `retrieve`, `update` and `delete`, take `resourceID` as their first argument, not `sessionID`. All three target /v1/sessions/{session_id}/resources/{resource_id} and differ in HTTP verb and return type:

```ts
client.beta.sessions.resources.retrieve(resourceID, { ...params });
// GET -> ResourceRetrieveResponse
client.beta.sessions.resources.update(resourceID, { ...params });
// POST -> ResourceUpdateResponse
client.beta.sessions.resources.delete(resourceID, { ...params });
// DELETE -> BetaManagedAgentsDeleteSessionResource
```

An update is sent as a POST. Ingrid puts the resource's ID in the first position of each call.